An inheritance rule in Claude Tag (Claude as a teammate in Slack) determines how a setting at one level relates to the level above it, and each setting has a rule of its own. Whether Claude is on can differ by level: a channel can turn Claude on while its workspace keeps Claude off. Instructions work differently, because a channel's instructions add to its workspace's. Scripts that use the Claude Tag API (beta, Claude Enterprise only) should consider each setting separately.